**Source files for a custom hillclimb results page**

`results.jsonl`, `_state.json`, `errors.jsonl` and `vN/change.*` are the files from which a custom hillclimb results page computes its numbers. Such a page is an extra HTML view of results, built beside `report.html` in the `claude-api` skill's eval tooling. `_state.json` supplies the split and the best variant. The order of work is fixed: run the report builder first, then compute every number from the files. No number is ever typed in.